**My agent shortens old tool outputs to save tokens, and now earlier thinking gets dropped. Why?**

Preserved thinking on the Claude API runs a prefix check: a replayed `thinking` block verifies only if the conversation before it is unchanged. Trimming or clearing `tool_result` content that you already sent changes that conversation. The diagnosis reports pattern `tool_results_rewritten` with kind `blocks_modified`.

Limit the size of each tool output before it goes out for the first time, so the stored version never needs to change. If you must prune on the client, do it only at a declared boundary, and make the prune a pure function of the growing history. Truncation code that reaches back into earlier turns is the usual place to look.